**Worked Example: Duplicate Callbacks After a Rejoin**

Suppose a developer's iOS app, built on the Zoom Video SDK, receives each callback twice after a user leaves a session and comes back. The developer turns to the Video SDK iOS preflight runbook in the partner-built Zoom plugin from Anthropic's knowledge-work-plugins repository.

The quick probes come first. Token issuance and the join flow succeed once end-to-end, so the first probe passes. Audio and video publish-subscribe operations complete with the expected callbacks, so the second passes too. The third probe requires that leave/rejoin work without leaked listener or stream state, and this one fails.

Next the developer compares the code with the runbook's lifecycle order: initialize the SDK client or context and register event listeners, generate or fetch the session token from the backend, join the session and establish media streams, then handle participant, media and control events during the active session. The app follows this sequence, registering its listeners each time it passes through the first step.

The gap appears in cleanup. The runbook advises leaving or ending the session, releasing helper and client resources, and removing listeners to avoid duplicate callbacks on rejoin. This app leaves the session but never removes its listeners, so the developer adds the removal.

With the event code open, the developer also reviews the runbook's advice on state. Participant state should be keyed by user/session IDs, subscribe/unsubscribe transitions should be reconciled for video, audio and share streams, and reconnect and device-change events should be treated as first-class state transitions. Before deploying the fix, the developer re-checks SDK version compatibility, which the runbook advises ahead of deployment updates.